Classic car restorers feed a workshop assistant three things per job: a mechanic's typed write-up, a service manual in PDF form, and an itemized parts list. The link builder worked for write-ups, then failed when a reference to the manual had no character offsets.

One Claude API response with citations enabled can contain several citation types, because the type follows the kind of document being cited. The code should branch on each citation's `type`:

| Document | `type` | Position fields |
| --- | --- | --- |
| Plain text (write-up) | `char_location` | `start_char_index`, `end_char_index` |
| PDF (manual) | `page_location` | `start_page_number`, `end_page_number` |
| Custom content (parts list, one block per item) | `content_block_location` | `start_block_index`, `end_block_index` |

All three documents can go in the same Messages API request to `claude-opus-5-6`, each with `"citations": {"enabled": true}`. The manual needs extractable text: Claude cannot cite images, so a PDF that is only a scan cannot be cited.